Someone choosing a Sonnet model for a new project on Claude Platform may find two similar version numbers and wonder which one is current. The answer is Claude Sonnet 5.6. The earlier Claude Sonnet 5 remains usable but carries the legacy label, so teams that already depend on it are advised to think about moving. The differences to expect during that move are described in Anthropic's guide to migrating from Claude Sonnet 5 to Claude Sonnet 5.6.